# Handover Memo: Taking Over the Survey Analysis Batches

To the new owner of the quarterly survey pipeline,

The pipeline sends customer survey responses to Claude through the Message Batches API, which processes Messages API requests in bulk and asynchronously. Each submission is called a Message Batch. Here is what the job requires of you.

**Where the batches live.** A batch belongs to a Workspace in the Claude Console. Your requests can view every batch created in the Workspace they run in, results included, no matter which teammate submitted it. Ours are in the analytics Workspace, so run your requests there. If the list looks empty, check the Workspace first.

**How long the results last.** Download them promptly and copy them to our warehouse. The download window is 29 days from the day a batch is created. Last quarter's batches still appear when you look for them, which can mislead you: after the window closes, a batch remains viewable while its results are no longer available for download. For anything older than 29 days, the warehouse copy is the one to use.

**How to pace submissions.** Rate limits come in two forms for this API. One applies to the HTTP requests you make, and the other applies to how many requests within a batch are waiting to be processed. Watch both.

**Why some quarters run slowly.** Processing might be slowed depending on current demand and on how much we submit. When that happens, expect that more requests could expire at the 24-hour mark, so start the job well ahead of the reporting deadline.